A QA tester checks her team's connector on her phone and files a bug: in the Claude mobile app she goes straight to the company's login page, while on her laptop she is first asked how she wants to sign in.

This is expected behavior for the beta Claude sign-in option for connectors. Claude shows the "How do you want to sign in?" dialog box on claude.ai and in Claude Desktop. The Claude mobile apps don't show it on any plan, so people there connect through the developer's login page as usual.

To see the dialog box on a phone, the tester can open claude.ai in the phone's browser, where Claude does show it. The plan matters too: on Enterprise, for example, the dialog box appears only on the connector's test page.